# Review Comments on a Draft Vendor Shortlist for Claude Enterprise

A colleague drafted a shortlist of integrations for the Claude Compliance API, the interface that lets security platforms monitor Claude activity. Each draft line is followed by the reviewer's comment.

> **Draft:** "Torch Security: scans chat text for policy violations."

**Incorrect.** Torch never touches conversation content, and it is read-only. It reads the Claude org directory and activity feed, ties each account to a real identity, and runs access reviews. Those reviews flag orphaned accounts, dormant access, and out-of-band group grants, meaning grants made outside SCIM, the user provisioning standard. List it under identity governance.

> **Draft:** "Trellix: requires writing a separate policy set for Claude."

**Please rewrite.** Trellix applies to Claude the customer-specific patterns and policies already defined for endpoint, server, and collaboration software. Its Data Security Engine evaluates all chat content, artifacts, and responses against customer-defined privacy policies, and the resulting detection and audit events are created in Trellix Helix.

> **Draft:** "Surf AI: lists MCP connections."

**Incomplete.** MCP is the Model Context Protocol. Surf AI reads Claude usage to detect MCP connections that were not sanctioned, and it also ties each to an accountable owner and drives remediation.

> **Draft:** "Theta Lake: a tool for security staff only."

**Too narrow.** The integration is meant for security, compliance, and legal teams. It brings Theta Lake's Investigation, Analytics, and Regulatory Compliance capabilities to Claude usage.

> **Draft:** "Any Owner can switch the API on."

**Incorrect.** Only the Primary Owner can enable it. Owners can create access keys, limited to their own organization.